**Briefing for Salesforce Administrators: Safeguards in Blackthorn Forge MCP**

Blackthorn Forge MCP is the MCP server through which Claude reads and writes Blackthorn Events data in a Salesforce org. This briefing collects the safeguards that Blackthorn describes for it. All of them are Blackthorn's own claims.

**Credentials.** Claude never sees the user's Salesforce password. Refresh tokens, the credentials that keep the connection authorized, are encrypted at rest.

**Data location.** There is no shadow database and no bulk copy of CRM data. Each read and write passes through standard Salesforce APIs and reaches the Blackthorn-managed objects that the team already works with, so Salesforce remains the system of record.

**Writes.** Blackthorn states that every write is guarded. A delete requires an explicit confirm flag.

**Identifiers.** The server resolves event names to Salesforce IDs on the user's behalf. It never asks for a raw record ID, and it never echoes internal field names into the chat.

**Open-ended queries.** For anything that the other tools do not cover, Blackthorn provides what it calls an "escape hatch," made up of two tools. One is an object-describe tool. The other runs queries in SOQL, Salesforce's query language, under two restrictions: it is SELECT-only, which confines it to reading records, and it is LIMIT-enforced, which caps the number of records that a query returns.